Raul maintains a monorepo in which a build script generates configuration files. One morning Claude Code complains about the project's MCP server list:

```
Can't read .mcp.json: it isn't a regular file or is larger than 2097152 bytes
```

The message names two conditions, and either one keeps Claude Code from reading `.mcp.json`. The path may be something other than a regular file, or the file may exceed 2097152 bytes. Raul checks both. The path is an ordinary file, but his script has been appending entries on every run and pushed it past the limit. He corrects the script and regenerates `.mcp.json` as a regular file no larger than 2097152 bytes, so that neither condition in the message applies any more.